**A 404 from continuing too early**

A 404 error on a streamed conversation can come from timing alone. Streaming hands you the response `id` at the very beginning, in the `message_start` event, which tempts a client to send its follow-up at once. On Claude API message threads (beta), where each follow-up names the previous `id` in place of resending history, that early request can fail. Record the `id` when it appears and hold the continue request until you receive `message_stop`.